A graduate student, Tobiah, ran `/deep-research` in Claude Code on a question about soil sensors. He has opened `/workflows` and sees phases with agent counts beside them, but he can't tell how to reach one agent's findings.

The progress view of a Claude Code dynamic workflow is driven from the keyboard. `↑` and `↓` move the selection between phases or agents. `Enter` or `→` goes deeper, first into the selected phase and then into a single agent's detail. `Esc` or `←` takes him back up one level. When an agent's detail is too long for the screen, `j` and `k` scroll it. Inside a phase with many agents, `f` filters the list by status, and each further press of `f` cycles the filter. The footer shows the key for each action.